After Anthropic declines an application, or after an earlier approval ends, a company looks for a stated time to reapply. With one given, it holds off until that time and uses **Apply again**; with none given, **Contact support** is the route. Both situations appear under one label for companies that applied to the beta Enterprise Frontier Safeguards program through a software vendor's link: the application page in the Verification Portal reads **Not eligible yet**.